Lena just closed a ticket from a customer who couldn't export more than 10k rows. She found one fix and a fallback, and she wants a page that helps the next person diagnose the same thing.

The troubleshooting template in the `/kb-article` skill, part of the customer-support plugin in Anthropic's knowledge-work-plugins repository, exists to diagnose and resolve a specific problem:

```
# [Problem description — what the user sees]

## Symptoms
- [What the user observes]

## Cause
[Why this happens — brief, non-jargon explanation]

## Solution
### Option 1: [Primary fix]
[Steps]

### Option 2: [Alternative if Option 1 doesn't work]
[Steps]

## Prevention
[How to avoid this in the future]

## Still Having Issues?
[How to get help]
```

The title describes what the user sees. Lena's main fix goes under Option 1, her fallback under Option 2, and the cause stays brief and free of jargon.